Before making his first call to Claude on Google Vertex AI, a data engineer named Luis starts sketching JavaScript to sign in to Google Cloud himself. He also wants the region and project written visibly in his script.

That sign-in code is unnecessary for the ordinary case. The `AnthropicVertex` client in `@anthropic-ai/vertex-sdk`, the Anthropic SDK for Google Vertex for TypeScript and JavaScript, automatically uses the default Google Cloud authentication flow. The constructor accepts the region and the project directly:

```js
import { AnthropicVertex } from '@anthropic-ai/vertex-sdk';

const client = new AnthropicVertex({
  region: 'global',
  projectId: 'my-project-id',
});
```

Luis replaces `'my-project-id'` with his own Google Cloud project ID in the `projectId` option. He passes no authentication option at all, so the client relies on the default flow.